Reuse across different use cases is the reason one part of a self-improving agent repays extra effort. Zach Lloyd, founder of Warp, observes that once the domain-specific knowledge component is set aside, the version written for a code review agent differs little from the version for any other agent. The part in question is the improver skill, the observer agent that refines a base skill from human feedback, and the Warp team recommends investing in it.